Turning a platform on or off in TRES Finance, changing a feature flag, or adjusting the commit strategy, cost basis strategy, balance diff, ERP, pricing or sync boundaries means working with Organization Settings and Platform Settings. Users of the TRES Finance plugin for Claude Code can read and change both sets of settings over the TRES MCP GraphQL API with the `tres-settings-management` skill.